The `capacity-plan` skill of Anthropic's Operations plugin closes with three tips. A plan should include all work, meaning BAU (business as usual), projects, support and meetings, because people aren't 100% available for project work. It should target 80% utilization as a buffer, since 100% means no room for surprises. It should also be reviewed monthly, because capacity plans go stale fast.